Enterprise Frontier Safeguards (EFS) needs an organization whose workspaces are all free of protected health information (PHI) when a company has or needs a Business Associate Agreement (BAA) and has no Legacy Zero Data Retention (ZDR). That is where the Claude Platform beta runs. The company's PHI workloads live elsewhere, in a separate organization with HIPAA readiness turned on, and HIPAA readiness requires a BAA with Anthropic.